**Fast mode requests need an availability check**

Fast mode is what a request asks for when it includes this setting:

```text
speed: "fast"
```

On Claude Opus 5.6, the setting leads to an error whenever fast mode isn't available for that request. Developers coming from Claude Opus 5.5 should look up fast mode availability ahead of the switch, then update each request that carries the setting.